**Q: Pilot group or tokens for everyone? What does the creator of Claude Code recommend?**

Boris Cherny, creator of Claude Code at Anthropic, said he usually advises giving everyone tokens, that is, a budget of model usage to experiment with. He raised the topic in an Office Hours conversation with DoorDash co-founder and CTO Andy Fang. Cherny said he hears the question all the time from engineering leaders, who are trying to work out whether to give everyone tokens and let them experiment or to start with a pilot in some subset of the organization. His stated reason for the broad option was: "give everyone tokens because you don't know who the innovation's going to come from." Fang replied that he agreed 100%.